**I'm drafting the project plan for Enterprise Frontier Safeguards and need names against tasks. Who owns what, including after launch?**

Plan for three roles with Enterprise Frontier Safeguards (EFS), which is in beta on Claude Platform:

- **Cloud admin:** runs a setup file provided by the Claude Console. The file creates the bucket and a key, and gives Anthropic access. It's available for Amazon S3 or Google Cloud Storage.
- **Organization Admin:** works inside the Claude Console to connect that bucket, turn on EFS for each workspace, and attach any key.
- **Reviewers:** people from your own organization who review Safety Cases.

The first two roles carry out the setup. The reviewers' work comes afterward, so assign them before you treat the rollout as finished.